Before showing results for a job-posting rewriter, a contractor budgets an afternoon to merge her score files into one tidy input for a visualization, plus a spreadsheet of scores across rounds.

The merge is unnecessary in the `/claude-api hillclimb` workflow. Each round of tuning the Claude app already leaves `summary.json`, `results.jsonl`, a `traces/` folder of saved conversations and `change.*` files describing the edit. The HTML report builder reads exactly those files from the flow directory, `.claude/hillclimb/<flow>/`, so nothing extra has to be produced.

Both builders, the full viewer `build-report.mjs` and the fallback `build-report-lite.mjs`, also write `trajectory/scores.tsv` as part of the build. Her remaining job is to wait until the round's runner has exited and then run whichever builder is available with `node` or `bun`.